A word-count rule of thumb carried over from older Claude models overstates how much text a newer one holds. Earlier models fit about 750k words into 1M tokens, and 200k tokens is roughly 150k words. The newer estimate for 1M tokens is near 555k words, or 2.5M Unicode characters, which is about 195k fewer words. The dividing line is the current tokenizer, which came in with Claude Opus 4.7.